**If I top up my own Console balance, does that help requests I'm billing to a customer?**

*One customer's account seems dry and I have plenty of credit.*

No. In Linked billing, a beta feature of Claude Platform OAuth, the credit that can pay is determined by the organization being billed. When your app bills a customer, that is the customer's Claude organization, so your balance plays no part. The direction flips when you've linked another company's app and it bills you: then your own organization is the one that pays.

To cover this customer's usage yourself, send the Claude API request with `bill_to` set to `self` or without `billing_policy`, provided that Anthropic hasn't limited your organization to billing customers.